A developer without a Team or Enterprise plan can't use Code Review, Claude's GitHub pull request reviewer, but can still get a review from Claude. The route open to every plan is the `/code-review` command in Claude Code. You trigger it yourself on your branch, and the work happens inside your own session rather than in response to pull request activity.